A mistyped or revoked token will not halt an agent's session in Claude Managed Agents (beta), and it will not be caught earlier either. The first sign of trouble comes during the session, as an emitted authentication or downstream error, after which the session continues. This follows from how vault credentials are handled: the values are stored as provided, with no validation before session runtime. Developers who want to notice a bad credential need to watch for those emitted errors.